**Four mistaken beliefs about speeding up a Claude API agent**

*"Finding the slow spot means guessing."* A developer whose application feels slow when it calls the Claude API has a tool for locating the delay. Running `/claude-api latency-optimize` in Claude Code measures where the application waits for the API, which gives the work a starting point.

*"Streaming only matters for plain chat text."* Streaming lets the model start sending a response before the whole output is complete, and in the Messages API it is broader than text. The stream delivers deltas, meaning incremental pieces of the response, for text, for tool use and for extended thinking. An agent whose responses involve tools or thinking is covered as well.

*"A latency eval for an agent has to be designed from nothing."* The Claude Cookbook offers a hands-on example to follow. Its latency optimization notebook, at https://platform.claude.com/cookbook/latency-optimization-latency-optimization, is runnable and builds a latency eval for a sample agent.

*"Latency techniques also take care of made-up answers."* Choosing a faster model, trimming tokens and streaming are aimed at response time and perceived responsiveness. Hallucinations in Claude's outputs have their own techniques. Two of them tie an answer to evidence: grounding responses in direct quotes, and verifying claims with citations. An agent that summarizes research reports, for instance, can be asked to quote the sentences it relies on and to cite where each claim comes from, and the team can then work on latency once those answers are good.